**The eight `...Error` names shared by Python, TypeScript and Ruby**

`BadRequestError` (400), `AuthenticationError` (401), `PermissionDeniedError` (403), `NotFoundError` (404), `UnprocessableEntityError` (422), `RateLimitError` (429), `InternalServerError` (500 or higher) and `APIConnectionError` (network failure) are the exception classes for Claude API failures in three Anthropic SDKs. Python, TypeScript and Ruby spell them identically, and only the qualifier in front changes:

```
anthropic.NotFoundError            Python
Anthropic.NotFoundError            TypeScript
Anthropic::Errors::NotFoundError   Ruby
```